The **Subject pattern** of a Linked billing (beta) OAuth app, matched against a token's `sub` claim, and the claim conditions under **Advanced match options** determine what `auth.claude.com` accepts as the app's client authentication. Anthropic's authorization server takes any token from the app's identity provider that matches them. For that reason, both should be made as narrow as the product's back end allows.